Whether you care about one end customer or all of them decides how you look for open restrictions and bans from Anthropic on Claude Platform. For a single user profile, the call is `GET /v1/user_profiles/{id}`. For the full set, list your user profiles with `enforcement_status[]=restricted` and `enforcement_status[]=banned`. Don't stop paging at a short or empty response, because more profiles can follow a page that has none or falls below `limit`. The list has ended only once `next_page` is `null`.